**Does anything in the deployment toolchain reject a tampered MCP tunnel image automatically? We pull with Docker and deploy with Helm.**

Neither tool checks the release signatures for you. For a Claude Enterprise MCP tunnel, Anthropic's release workflow signs three artifacts: the Helm chart, the `tunnel-gateway` image (the proxy), and the `tunnel-client` image. Helm, Argo CD, and Docker all leave those signatures unchecked, so a successful pull or deploy tells you nothing about them.

Verification is the job of the engineer who deploys the tunnel stack. Use cosign 3 or later, and run the check before each install and again before each upgrade. A check that you ran on an earlier release doesn't cover the one that you are moving to.